A backend engineer at a travel agency built an agent-facing tool that reads identifying context from an incoming request header. When the tool runs as a progressive web app (PWA), the header is sometimes there and sometimes absent, and his server logic breaks.

The partner-built Zoom plugin in Anthropic's knowledge-work-plugins repository covers this case in its Zoom Contact Center web troubleshooting guide, under "App Context Header Missing in PWA." According to the guide, the PWA path does not provide the `x-zoom-app-context` header consistently, so code that depends on it cannot count on receiving it.

The fix that the guide gives has two parts used together: call `getAppContext()` to obtain the app context, and use a backend token decryption flow. The engineer therefore stops relying on the header in the PWA and handles decryption on his server.